Vals is a plugin made by Val Town and listed in the Claude marketplace, under the plugins part of claude.com. Its stated job is to let a user build and deploy on Val Town. The listing names Val Town itself as the maker, so the plugin comes from the same company whose platform it targets. The plugin's address in the marketplace is `https://claude.com/marketplace/plugins/vals`.